The Managed Agents beta header is a dated string, shown below. Claude Managed Agents has beta status on all four platforms that offer it: the Claude API, Amazon Bedrock, Claude Platform on AWS, and Claude Models on Google Cloud (Anthropic managed). The date in the header value is written year, month, day.

```text
managed-agents-2026-04-01
```